`product` names the product surface behind a row of `GET /v1/organizations/analytics/usage_report`, the legacy Claude API usage report for Claude Enterprise organizations, read with a `read:analytics` key and populated through `group_by[]=product`. Values include `chat`, `claude_code`, `cowork`, `office_agent`, `claude_in_chrome`, `claude_design`, `claude-tag`, `chat_cowork_unified`, `claude_meetings`, `science` and `cc_security_autopatch`. `claude-tag` is Claude Tag, the Claude product in Slack, and `cc_security_autopatch` is work that Claude Security runs for the organization. The field can be null when usage cannot be attributed to a known surface, and some unattributed usage is reported as "other".